**When `OTEL_RESOURCE_ATTRIBUTES` and `OTEL_SERVICE_NAME` are ignored in the Code tab**

`OTEL_RESOURCE_ATTRIBUTES` and `OTEL_SERVICE_NAME` are the OpenTelemetry variables for custom attributes and the service name on Claude Code telemetry. Claude Desktop sets both of them itself in local Code tab sessions. For that reason, when no managed source (an MDM policy or a managed settings file, for example) sets either variable, Claude Code ignores the values it finds for them in user, project or local settings files.